**I've built transcription pipelines before, and now I need to know who said what in a Zoom Video SDK session on Windows. Is there a stream for each speaker?**

There is: `onOneWayAudioRawDataReceived`. This `IZoomVideoSDKDelegate` callback delivers audio from one specific user and passes an `IZoomVideoSDKUser*` identifying that user. The Zoom plugin's raw audio capture guide, in Anthropic's knowledge-work-plugins repository, calls it best for transcription per speaker, but it also notes that per-user audio requires special setup.

```cpp
void onOneWayAudioRawDataReceived(AudioRawData* data,
                                   IZoomVideoSDKUser* user) override {
    // Audio from specific user
    // Best for transcription per speaker
}
```

In the guide's sample code, `user->getUserName()` prints the name of the person the audio came from.